A chess-coaching app analyzes a player's whole tournament in one agent run with a spending cap. Some runs go quiet after game six of nine, and the app shows a generic "Something went wrong" banner. The developer wants to tell players the true reason.

The reason is reported by Claude Managed Agents (beta). A session's `budget` sets `max_list_cost`, a ceiling on the session's consumption priced at public list rates. Once the running total reaches that ceiling, the session issues no new model requests, pauses, and goes idle with the stop reason `budget_reached`.

The app can check the stop reason whenever a session goes idle and, on `budget_reached`, show "Analysis paused at its spending limit" in place of the error. Enforcement happens between model requests, so the request that crossed the cap completed before the pause, and the final list cost may sit a fraction past the cap.